# Textbook passage: limits the model can see and limits it cannot

Cost controls on the Claude Platform differ in scope and in whether the model knows about them.

**Scope.** `max_tokens` bounds the length of one response. A session budget bounds what one Claude Managed Agents session can spend in total. A workspace spend limit stands behind both as the final backstop.

**Visibility.** The effort parameter governs how much thinking, tool calling and self-verification the model does, and the model can see it. Lower effort usually generates fewer tokens, which makes effort the control for saving money. `max_tokens` is invisible to the model. A response is not planned to fit under it, so lowering it produces no economy: a turn that needed more room is discarded, and its tokens are billed anyway.

Two consequences follow.

1. *A generous cap is not itself a charge.* Billing counts the tokens generated. A short reply under a large cap is billed as a short reply. For agentic work, set `max_tokens` to 64,000. Move to 128,000, the maximum, when losing a single attempt to a cut-off would be costly. Responses that large should be streamed.
2. *The visible answer is not the whole response.* Thinking counts toward `max_tokens`, and many Claude models think by default. A prompt that asks only for "spam" or "valid" still needs room for thinking; with a cap sized for the one word, the response can end before any text appears.

**Check your understanding.** A team halves `max_tokens` and expects replies half as long. The replies that already fit have no reason to change, because the model never saw either value. The ones that no longer fit are cut off and still paid for.